An engineering-led organization may want every record in one tool with one timestamp authority, and it can get that by making the repository's markdown files authoritative while the older tracker points to files within commits. A team that keeps Jira, ServiceNow or a requirements tool as the official record can do the reverse. Its markdown serves as a working copy, and Claude loads the record when a session begins, then returns the outcome over an MCP connector during the session that produced the spec or plan. Both arrangements appear in Anthropic's "The AI-native SDLC playbook" as single-source-of-truth configurations.